**Q: I've used RFdiffusion for years and like it. Surely one good backbone generator is enough for a binder-gauntlet campaign?**

The binder-gauntlet step catalogue, in Anthropic's life-sciences repository, asks for more: at least two different generators across the campaign. RFdiffusion or a successor can be one of them. Other examples it names are BindCraft, PXDesign, BoltzGen, Proteina-Complexa and the ESM cookbook's gradient-guided design through ESMFold2, and another open generator you have installed also qualifies.

Your choice affects the next step. Some of these generators design the sequence as well as the backbone. For a batch made with one of them, the sequence design step (step 2) becomes a redesign or is skipped.